# Worked example: reading one Claude for PowerPoint turn

A Claude Enterprise organization routes Claude for M365 traces to its own OpenTelemetry collector (direct-provider deployments on Amazon Bedrock, Google Cloud Vertex AI, Microsoft Foundry, or an LLM gateway can do so too). A user signed in with a Claude account attaches a file and asks for several slides in "Ask before edits" mode.

1. A `file.upload` span arrives with `file.upload.success` `true`, plus `file.upload.size_bytes` and `file.upload.mime_type`. Its `file.upload.file_id` begins with `local_`, so the file stayed in the add-in. Otherwise the value would be an Anthropic Files API identifier, or missing after a failure.
2. An `agent.compaction` span, SpanKind `CLIENT`, sits under the turn's root, `agent.query`. Its events are `compaction_start` and `compaction_complete` (a failure uses `compaction_error`). `compaction.trigger` is `proactive`: the conversation was summarized before a request became too long, the case labeled `reactive`. The span also has `compaction.success`, the token counts, `office.platform`, and `office.version`.
3. An `agent.stream` span for a model call shows `first_token` and `stream_complete`.
4. Claude calls `delegate_slides`, which builds slides in parallel with slide workers. The `agent.subagent_stream` spans for the workers' model requests and visual checks are children of that span, not of each worker's own tool span. A subagent request that the add-in cannot attribute among several running tools would start a separate trace.
5. An `execute_office_js` span has `tool.accept_decision` `deferred`. The user declined its card mid-run, and it ended the usual way, with `tool.success` `false` and `tool.error_type` `user_rejected`.
6. The user also declined an `update_setting` change. That `auto_accept` span reads `tool.success` `true`, and `tool.output` reveals the outcome.